After adjusting the settings for an internal code-review agent, Daniel, a Node.js developer, sees his program fail with a message containing `option can't be sent to Claude Code`. His first instinct is to reinstall the package and check that the command-line tool is present.

This message comes from the TypeScript version of the Claude Agent SDK, and it concerns `Options`, the settings passed to the SDK. The message names the option at fault, and the fix is to correct that specific option. Daniel reads which name the error gives, finds that entry in the `Options` his code supplies, and compares it with the TypeScript `Options` reference. A missing Claude Code CLI would look different in TypeScript, with messages such as `Native CLI binary for <platform>-<arch> not found`.